**I'm writing a system prompt for a Claude Mythos 5.2 coding agent. Is there sample wording for approvals and progress updates?**

Yes, on the "Prompting Claude Fable 5.2" page, which applies to Claude Mythos 5.2 as well as Claude Fable 5.2:

```
https://platform.claude.com/docs/en/build-with-claude/prompt-engineering/prompting-claude-fable-5-2.md
```

It supplies prompt text and advice on both topics you named. The same page also addresses effort, early stopping, code ownership, subagents, built-up caution, reports and refusals, and instructions and harnesses that were written for earlier models. Before editing your prompt, note that the page specifies the order in which to apply its advice, so you don't have to guess which change comes first.